**Telling the customer when the agent arrives and departs**

During co-browsing, the customer sees the banner "Support agent is now helping you" once help begins and "Support agent has left" when it stops. At those same moments the page records `form_assistance_started` and `form_assistance_ended`. The Zoom plugin's Form Completion Assistant quick start, in Anthropic's knowledge-work-plugins repository, triggers this from two Zoom Cobrowse SDK session events: `agent_joined` for the arrival and `agent_left` for the departure. The departure handler reads:

```javascript
session.on("agent_left", () => {
  showBanner("Support agent has left");
  trackEvent("form_assistance_ended");
});
```